**Q: What's the startup-to-shutdown order for the Zoom plugin's Windows video bot?**

The Zoom plugin's Windows Meeting SDK example has four stages. It initializes the SDK with the web domain `https://zoom.us`. Next it authenticates: `CreateAuthService` makes the auth service, a listener is attached that triggers the example's `JoinMeeting` function, and `SDKAuth` receives a JWT in `AuthContext.jwt_token`. A Windows message loop then runs, and `CleanUPSDK()` follows when the loop exits. Condensed:

```cpp
InitParam initParam;
initParam.strWebDomain = L"https://zoom.us";
InitSDK(initParam);

CreateAuthService(&authService);
authService->SetEvent(new AuthServiceEventListener(&JoinMeeting));
AuthContext ctx;
ctx.jwt_token = L"your_jwt_token";
authService->SDKAuth(ctx);

MSG msg;
while (GetMessage(&msg, nullptr, 0, 0)) {
    TranslateMessage(&msg);
    DispatchMessage(&msg);
}

CleanUPSDK();
```